**Saving a Skill-generated file only when one was found**

To store a presentation that Claude created with an Agent Skill, a Python program should attempt the download only if it located a file ID in the Messages API response. Starting the variable at `None` and testing it afterward handles that. The extraction loop below matches current code execution tool versions, and `output_path` is the local destination. Fetching uses the Files API method `client.files.download`, and saving uses `write_to_file`.

```python
file_id = None
for block in response.content:
    if block.type == "bash_code_execution_tool_result":
        if block.content.type == "bash_code_execution_result":
            for output in block.content.content:
                file_id = output.file_id

if file_id:
    file_content = client.files.download(file_id=file_id)
    file_content.write_to_file(output_path)
```